**How to shape Claude's output: four techniques from the July 2024 documentation**

These techniques come from the Claude documentation that served as the knowledge base for the Claude Cookbook guide "Retrieval augmented generation" (July 2, 2024). That documentation was written for older models, so each item describes the guidance as it stood then.

1. **Assign a role in the system prompt.** In a financial analysis example, a role-based system prompt led Claude to a more detailed, structured and actionable analysis than a prompt with no specific role.

2. **Pair XML tags with other prompting methods.** Multishot prompting, meaning several examples in the prompt, used `<examples>` tags. Chain of thought, meaning step-by-step reasoning before the reply, used `<thinking>` and `<answer>` tags. The combination was said to produce "super-structured, high-performance prompts". One suggested instruction read:

```
Before answering, explain your reasoning step-by-step in <thinking> tags
```

3. **Start the response yourself.** Mid-response prompting meant supplying the opening of Claude's reply. With the Text Completions API, a developer pre-filled part of the response inside the prompt. With the Messages API, the response was continued when the last message carried the assistant role.

4. **Use one tool to get JSON.** Supply a single tool rather than several, and set `tool_choice` so that the model is instructed to use it. Phrase the tool's name and description from the model's point of view, since the model is the one passing input to the tool.